**Which picture formats can be stored for Claude to look at?**

Four formats qualify when a picture is stored with the Claude Files API for a visual task such as reading a floor plan: JPEG, PNG, GIF and WebP. Their MIME types are `image/jpeg`, `image/png`, `image/gif` and `image/webp`. Once the floor plan is uploaded, a message brings it in by ID instead of resending the picture, and every current Claude model can take images. The Messages API piece that does this is the `image` content block:

```json
{"type": "image", "source": {"type": "file", "file_id": "file_011CPMxVD3fHLUhvTqtsQA5w"}}
```